**When more people use Claude Enterprise, settings need a second look**

As a Claude Enterprise user base expands, consumption has to be managed, and usage guardrails are what administrators configure for that purpose. Growth is also the cue to look again at the organization's policies on retaining data, the cadence for audit logs, and the default visibility of projects. Anthropic describes this combination of review and configuration as revisiting the organization's governance posture.